**As I understand it, the directory skill in UKG Anywhere for Claude looks people up without changing their records. Do I have that straight, and what can it tell me?**

You have it straight: `ukg-directory-skill`, the UKG Directory skill in the UKG Anywhere plugin, answers read-only questions about the UKG directory. For an individual, it can tell you who someone is, their employment details, their work location and their work email. Reporting lines are covered as well. The skill answers who reports to whom, and that includes team rosters and org charts, so you could ask it who a colleague's manager is or who is on a given team.